**Fewer repeated tool calls when another model takes over**

When a response in Claude Code is flagged, some tool calls may already be under way by the time a fallback model steps in. To make that model less likely to repeat them, Claude Code began informing it which calls had started. The improvement to fallback after a flagged response came on January 5, 2027, in Claude Code 2.1.359.